"Build an agent that thinks across tool calls", an Anthropic example for thinking on Claude Platform, uses a small inventory agent as its sample project. Thinking here means the work Claude does before it answers. The agent has two defining behaviors: it reasons between its tool calls, and it keeps that reasoning from one turn to the next. Agent work belongs with math, coding and analysis among the tasks where thinking helps most, because the answer depends on steps.